The Hello World Zoom App quick start, an example in the partner-built Zoom plugin for Claude, lists three prerequisites. The first is Node.js version 18 or later, written as "Node.js 18+". The second is an ngrok account, and the quick start notes that the free tier works. The third is an app created in the Zoom Marketplace with the type "Zoom App".